**Questions developers ask before writing their own refusal retry for Claude**

*How does my application know that Claude declined a request?*
Look at the stop reason on the response. Under Claude Platform's refusals and fallback feature, a declined request carries `stop_reason: "refusal"`.

*Is a refusal the end of the road for that request?*
Often it is not. Another Claude model can usually answer the same request, so the application can resend it elsewhere.

*Why would I write the resend logic myself?*
There are two reasons. One is that you need custom logic. The other is that the model you call has no server-side fallback, meaning a fallback handled on the server rather than in your code. Claude Haiku 5.5 is such a model, so an application built on `claude-haiku-5-5` that wants a second attempt has to make it from its own code.

*Which models support retrying a refused request on another model?*
Twelve model IDs are supported:

- Fable: `claude-fable-5-2`, `claude-fable-5-1`, `claude-fable-5`
- Mythos: `claude-mythos-5-2`, `claude-mythos-5-1`, `claude-mythos-5`
- Opus: `claude-opus-5-6`, `claude-opus-5-5`, `claude-opus-5`
- Sonnet: `claude-sonnet-5-6`, `claude-sonnet-5-5`
- Haiku: `claude-haiku-5-5`

*Does a simple loop over models cover every kind of request?*
It has an exception. When the refused request turns on Resumable Messages, a separate Claude Platform feature, the plain loop that resends the request to one model after another is the wrong procedure. Follow Anthropic's guidance titled "Refusals and fallback with Resumable Messages" for those requests.